The redline best practices in the `/review-contract` skill, from the Legal plugin of Anthropic's knowledge-work-plugins repository, go beyond exact and balanced wording. Each proposed edit should carry a brief, professional rationale suitable for sharing with the counterparty's counsel. YELLOW (Negotiate) items need a fallback position in case the primary ask is rejected. Redlines should be marked as must-haves or nice-to-haves. Tone and approach should be adjusted to whether the counterparty is a new vendor, a strategic partner, or a commodity supplier.